# Two ways script reaches the page in Claude's browser toolset

The browser toolset class, in beta in the Python and TypeScript SDKs, passes Claude's browser calls to a driver, the code you supply to operate the browser. Each action is a member, such as `navigate` or `left_click`. Script can enter a page through two members, and each needs its own defense.

**The explicit route: `javascript_exec`.** This member starts disabled. Once it is on, a script can send what the page holds to any address within the browser's reach. Leave it off until egress rules, the network limits on outbound traffic, allow connections only to the hosts the task requires.

**The indirect route: `navigate`.** Navigating to a URL that begins with `javascript:` executes that script in the page already open. Disabling `javascript_exec` does nothing to this route, so the driver has to refuse such URLs.

The approval callable, `confirm`, might look like a safety net. When you pass one, the SDK consults it before each call that is about to run, whichever member is involved, and the callable chooses what a person reviews. A toolset built without one asks nothing. A typical gate goes by name:

```python
GATED = {"javascript_exec", "file_upload"}

def confirm(context):
    name = context.member
    if name not in GATED:
        return True
    ...  # ask a person about the gated members
```

To this function, a `javascript:` URL arrives labeled `navigate`, which is not in `GATED`, so it is approved. Anthropic's example stays protected because its URL policy, the check applied to the URL of a `navigate` call, refuses these URLs before `confirm` is reached.